Task definition, collaboration patterns and monitoring are the three subjects shown in real demos during a session on async agents, the kind of agent that carries out complex tasks independently. Alongside those demos, viewers get lessons learned from production deployments, listed under usage patterns and best practices. Anthropic and Cognition offer this material on demand in their webinar "Mastering Async Agents: Production Insights from Cognition Labs".